At the end of each month, a Java back-office service for a property manager needs Claude to produce a finished file and hand it to the service for storage. The developer knows she wants to equip Claude with a skill for the job, but not which classes to import or how to fetch the result.

Agent Skills is the Claude API feature she is after. In the Java SDK it is non-beta, so the request goes through `client.messages()` and not `client.beta().messages()`. Three types are involved: `ContainerParams`, `SkillParams` and `CodeExecutionTool20260521`, the code execution tool class used with this feature.

The output is a file identified by an id. Once the service has that id, it retrieves the file through the client's `files()` path:

```java
client.files().download(fileId)
```